**`input_examples` must validate against `input_schema`**

`input_examples` is a field of a Claude API tool definition that holds an array of example input objects. Each object has to be valid against the same tool's `input_schema`, the JSON Schema for its parameters. Consider the field for complex tools: those with nested objects, optional parameters or format-sensitive inputs. Here, `unit` is optional, and the samples show the input with and without it.

```json
{
  "name": "get_weather",
  "description": "Get the current weather in a given location",
  "input_schema": {
    "type": "object",
    "properties": {
      "location": { "type": "string" },
      "unit": { "type": "string", "enum": ["celsius", "fahrenheit"] }
    },
    "required": ["location"]
  },
  "input_examples": [
    { "location": "San Francisco, CA", "unit": "celsius" },
    { "location": "San Francisco, CA" }
  ]
}
```